In the codebase of a payments startup's dependency scanner sits a helper that builds model names by gluing strings together. Its author guessed at the naming pattern, and now a teammate wants to know what each name actually points to and whether it will keep pointing there.

Guessing is unnecessary. Claude model naming involves three things: model IDs, aliases, and pinned snapshots. Claude Platform explains how they work on the "Model IDs and versioning" page, https://platform.claude.com/docs/en/about-claude/models/model-ids-and-versions.

The scanner runs on Claude Mythos 5, available only to organizations verified through Anthropic's verification programs. Its model ID depends on the platform: `anthropic.claude-mythos-5` on Amazon Bedrock, and `claude-mythos-5` on the Claude API, Microsoft Foundry, and Claude Models on Google Cloud (both Google managed and Anthropic managed). The team deletes the helper, stores those exact IDs in configuration, and reads the versioning page to settle the question about aliases and snapshots.